**Q: I want to add one office range to our Claude API IP allowlist. I can just POST that single range and it gets appended to the existing ones, right?**

No. The beta endpoint for this is called Replace IP Allowlist, and it replaces the whole list:

```
POST /v1/organizations/ip_allowlist
```

The organization's IP allowlist is swapped for the new list in one atomic write, and any range the request leaves out is removed. A request holding only your office range asks the API to drop everything else. To add a range, send all the ranges you want to keep together with the new one. This call also does not turn enforcement on or off, so the list stays enforced or unenforced as it was before.